A piano teacher wants her assistant in Claude to write lesson reminders on Sunday evening, let her look them over, and have them go out later in the week. AgentMail, a Claude marketplace connector that gives AI agents their own email inboxes, supports this with drafts. An agent can create, list, read, update, send and delete drafts, and sending supports scheduling. It writes a reminder with `create_draft`. She can see the pending ones through `list_drafts` and open one with `get_draft`. If a lesson time is wrong, `update_draft` fixes it, and `delete_draft` discards a reminder for a cancelled lesson. When a draft is ready, `send_draft` sends it, and because sending comes with scheduling, it can be set for a later time.